**The `outcome` field in MCP Inspector per-call load output**

`outcome` records how a call ended in the NDJSON file that the MCP Inspector CLI writes with `--load --output <path>`. It takes one of three values. `ok` marks a successful call. `tool_error` marks a tool that ran and reported a failure, and the line's `message` holds the result's text. `error` marks a call that threw, and `message` holds the thrown message.

```json
{"seq":17,"worker":3,"startMs":412.5,"latencyMs":14.218,"outcome":"ok"}
{"seq":18,"worker":0,"startMs":415.02,"latencyMs":30001.4,"outcome":"error","message":"Request timed out"}
```